`from anthropic import AsyncAnthropic, DefaultAioHttpClient` imports the two classes needed to run the Anthropic Python SDK on aiohttp. This backend is the performance option for async Claude API workloads with high concurrency, and it takes the place of the default httpx2 backend. It requires installing `anthropic[aiohttp]`. An instance of `DefaultAioHttpClient` is then passed as `http_client`:

```python
from anthropic import AsyncAnthropic, DefaultAioHttpClient

async def main():
    async with AsyncAnthropic(http_client=DefaultAioHttpClient()) as client:
        ...
```